How far an Enterprise Admin API key reaches depends on its scopes. For the majority of them, the limit is the organization where the key was created. Reaching beyond it is possible for keys with Compliance API, group, or audit scopes. The wider territory comes from the usual Claude Enterprise arrangement, in which several linked organizations can sit under one parent organization.